`GetMeetingVideoController()` is the method on the Zoom Meeting SDK's `IMeetingService` that returns the `IMeetingVideoController`. That controller is the entry point to three advanced video helpers. Its `GetMeetingCameraHelper(userid)` returns an `IMeetingCameraHelper`, its `GetSetVideoOrderHelper()` returns an `ISetVideoOrderHelper`, and its `GetMyCameraController()` returns an `ICameraController`. The Windows Meeting SDK guide in the partner-built Zoom plugin (anthropics/knowledge-work-plugins) lays out the path like this:

```
IMeetingService
  └─► GetMeetingVideoController()
        ├─► GetMeetingCameraHelper(userid)    // Remote camera PTZ control
        ├─► GetSetVideoOrderHelper()          // Gallery video order (Windows)
        └─► GetMyCameraController()           // Local camera device (Windows)
```